Math calculations, scientific data and general knowledge are the areas where the Claude Cookbook's Wolfram Alpha recipe (Python, April 3, 2024) tells Claude its tool is useful. Claude learns this from text inside the tool definition, which also states that the tool reaches the Wolfram Alpha knowledge base. That text is the `description` value of the tool named `wolfram_alpha`, sent to the Claude API in the `tools` list:

```python
description = (
    "A tool that allows querying the Wolfram Alpha knowledge base. "
    "Useful for mathematical calculations, scientific data, and general knowledge questions."
)
```